**Decision guide: should a Claude API agent be decomposed to save money?**

Decomposition splits an agent task into parts and assigns each to the least expensive model that can manage it. The questions below draw on the Claude Cookbook's "Cost Optimization on the Claude API" (August 9, 2026), which tested five Haiku subagents for gathering facts and one Sonnet call for deciding auto insurance claims.

**1. Is much of the work mechanical?** Once a plan exists, execution is often simple enough for Haiku and sometimes needs no model at all. Planning and judgment tend to need a bigger model.

**2. How large is the saving?** In the guide's saved run, the decomposed agent made 120 requests across ten claims and still cost only $0.0188 and $0.0187 per task in its two trials. That is about $188 per 10,000 tasks and roughly 90% below the Opus baseline.

**3. Does it clear the quality bar?** An eval, a fixed set of tasks with known correct outcomes, answers this. The decomposed agent scored 9/10 twice. All escalation cases were right, but one routine claim was wrongly denied in each trial, making it less accurate than a single model reading the full underwriting manual. With a bar of 10/10, the guide rejected it: a configuration that is cheap and slightly wrong is not an optimization, and the eval is there to expose such configurations.

**4. Are there enough trials to trust the comparison?** Agent loops are nondeterministic, so identical settings can produce different scores. For a production workload, keep adding trials until the error bars shrink and adjacent configurations no longer swap places between runs.

Adopt decomposition only if the saving in question 2 comes with a passing answer to question 3 that holds up under question 4.